For a low-cost default model in a cookbook example, the suggested choice is `claude-haiku-5-5`. It is one of four models that the contributing guide names as current, the others being `claude-opus-5-5`, `claude-sonnet-5-5` and `claude-fable-5-1`. Dated model IDs are not allowed, and aliases are preferred where they exist because they are easier to maintain. Model usage gets checked automatically by Claude during pull request review. This guidance is part of the notebook best practices in the Claude Cookbooks repository.